**Q: An older guide says to start a line with # to save a quick memory in Claude Code. It isn't working for me. Is it broken?**

It isn't a bug, because the shortcut was taken out. Claude Code 2.0.70 (December 15, 2025) removed the # shortcut for quick memory entry, so the guide describes earlier versions. The replacement given with that release was to tell Claude to edit your CLAUDE.md file instead. Write the request as an ordinary prompt, for example:

```
Add a note to my CLAUDE.md that this project uses tabs for indentation.
```

On 2.0.70 and later, asking for a CLAUDE.md edit takes the place of typing #.